Priya analyzes commercial real estate debt at a small investment shop, and she does much of her drafting and number work in Claude. She wants her assistant to be able to draw on a specialist market data provider while she works, instead of switching between windows to look things up.

TreppMCP is the listing that fits her need. It is a connector from Trepp, available on the Claude marketplace, where the page offers an "Add to Claude" button. The connector brings Trepp's data, analytics and market intelligence directly into AI workflows. Its stated coverage spans four areas: CRE (commercial real estate), CMBS, CRE CLO and Lending. Priya's work on property debt sits inside that scope, so adding TreppMCP puts Trepp's information in the same place as her analysis.